**Q: There's a thread in Slack with a huge back-and-forth, and honestly all I want to know is what got decided and who has to do what. Is there a feature for that?**

That is the job of Instant Summaries, a Slack AI feature enhanced by Anthropic's Claude models. As described in Anthropic's customer case study on Slack, it delivers prompt conversation summaries of both channels and threads. The summaries highlight key decisions and action items, and they are tailored to the user reading them. The same case study reports that Slack's summarization and recap features saved the average user 97 minutes per week.